**Q: With around 700 accounts, how did Anthropic's Jared Sires decide whom to contact first?**

He had Claude rank the accounts for him every morning. In one of his first experiments with Claude, described in Anthropic's June 5, 2026 article, account executive Jared Sires combined Claude with Apps Script, Google's lightweight development platform. The setup pulled product usage data from internal systems, and Claude ordered his accounts by how fast they were growing. "Each day Claude would give me a brief on who I needed to focus on based on how much they were using," he said. With 700 accounts in his book, that brief helped him determine where to spend his outbound time.